# Which plugins does my organization install and invoke?

An Enterprise-plan administrator can answer this without running a telemetry exporter. Anthropic's records hold daily counts of installs and invocations for each plugin across Claude Code and Cowork, and the administrator can break them down by product, user, or RBAC (role-based access control) group. One aggregate row labeled `third-party` collects any plugin activity that reached Anthropic with no name attached. The Analytics API serves these counts from this endpoint:

```text
GET /v1/organizations/analytics/plugins
```